**Q: What does the upload call look like in C# for Claude's file storage, and where do I find the ID afterwards? I want to keep it in my database.**

That feature is the Files API. In Anthropic's C# SDK (12.41.0 or later, no beta header), you call `client.Files.Upload` with a `FileUploadParams` whose `File` is a `BinaryContent`:

```csharp
AnthropicClient client = new();

FileMetadata meta = await client.Files.Upload(new FileUploadParams
{
    File = new BinaryContent
    {
        Stream = File.OpenRead("doc.pdf"),
        FileName = "doc.pdf",
        ContentType = new("application/pdf"),
    },
});
Console.WriteLine(meta.ID);
```

The awaited result is a `FileMetadata`, and the identifier is `meta.ID`, with both letters capitalized. That is the value to store, since later message requests refer to the file by it. `FileMetadata` and `FileUploadParams` come from the `Anthropic.Models.Files` namespace.